Claude Code was used by 500+ engineers at Smartsheet, the work management software company. Smartsheet reported that those engineers shipped 3x more code and merged 31% more pull requests than peers on the same teams. The highest-performing engineers reached 5 to 7x their previous output, and cycle time across the organization dropped 28%.